**I maintain an internal wrapper around the Claude API that many teams use. What rule should decide whether it attaches the interleaving beta header?**

Look at the `type` inside the request's `thinking` parameter. Interleaved thinking, which is Claude reasoning between tool calls, is switched on differently in each mode:

- Adaptive thinking, `thinking: {"type": "adaptive"}`, interleaves automatically, so no header is needed.
- Legacy manual extended thinking, `thinking: {"type": "enabled", "budget_tokens": N}`, needs the `interleaved-thinking-2025-05-14` beta header.

Check the model as well. The header works on Claude Sonnet 4.6 (where it is deprecated), Claude Opus 4.5, Claude Sonnet 4.5 and Claude Haiku 4.5. On Claude Opus 4.6, only adaptive thinking interleaves. Claude 4.7 and later models return a 400 error for manual extended thinking.